**Don't workloads on Control Plane need stored keys to reach AWS? And can I get my setup out as Terraform?**

Stored keys aren't needed, according to the Control Plane plugin's listing on the Claude marketplace. Workloads reach AWS, GCP, and Azure through the cloud accounts you have registered, without stored keys. The listing makes this statement for those three clouds. On your second question, the plugin lets you export your setup to Terraform, and its tools include `export_terraform`. It also lets you install services from the Template Catalog, and the tool list has `browse_templates` and `get_installed_template`.